**Which kind of Zoom app do I create to stream media from meetings, and which events does it have to subscribe to?**

For Realtime Media Streams (RTMS) in meetings and webinars, the Zoom plugin for Claude describes a user-managed General App. Go to marketplace.zoom.us, click Develop → Build App, and choose General App → User-Managed. Under Features → Access, turn on Enable Event Subscription. Then use Add Events, search for "rtms", and select `meeting.rtms_started` and `meeting.rtms_stopped`. If your app also covers webinars, add `webinar.rtms_started` and `webinar.rtms_stopped` too.